Quotes from a moving company's website take a while to appear, and the Go developer has been subtracting log timestamps in a spreadsheet to see how much of the wait is the inventory lookup and how much is Claude wording the estimate.

OpenTelemetry tracing gives that breakdown through nesting. A span is a timed record of one operation, and spans can contain other spans. When the Anthropic SDK is called from inside one of the application's spans, three layers form: the application span contains the SDK span, and the SDK span contains the Claude API span.

```go
ctx, span := otel.Tracer("my-service").Start(ctx, "build_quote")
defer span.End()
message, err := client.Messages.New(ctx, params)
```

Two registrations come first in Go. `otel.SetTracerProvider(provider)` must run before the call, and `otel.SetTextMapPropagator(propagation.TraceContext{})` is required for the API span to join the trace.